# Code review: porting a Managed Agents event stream to Google Cloud

A teammate's script follows a Claude Managed Agents session through the beta Stream Events endpoint, which returns server-sent events. The original version targets the Claude API and matches the documented call:

```bash
curl https://api.anthropic.com/v1/sessions/$SESSION_ID/events/stream \
    -H 'anthropic-version: 2026-10-21' \
    -H 'anthropic-beta: managed-agents-2026-04-01' \
    -H "Authorization: Bearer $ANTHROPIC_API_KEY"
```

The pull request moves the script to Google Cloud (Anthropic managed) by changing only the hostname to `claude.googleapis.com`. Two review comments follow.

**Comment 1: the path is incomplete.** On Google Cloud (Anthropic managed), the URL names the project, the `global` location and the workspace id before it reaches the API path. The familiar `/v1/sessions/$SESSION_ID/events/stream` part comes after `/invoke`. As a result `/v1` appears twice in the address, once after the host and once after `/invoke`.

**Comment 2: the bearer value is still the API key.** The Google Cloud example authenticates with a Google Cloud access token, produced by `gcloud auth application-default print-access-token`. The header keeps the `Authorization: Bearer` form, and only the value after `Bearer` changes.

The revised command addresses both comments:

```bash
curl https://claude.googleapis.com/v1/projects/$ANTHROPIC_GOOGLE_CLOUD_PROJECT/locations/global/workspaces/$ANTHROPIC_GOOGLE_CLOUD_WORKSPACE_ID/invoke/v1/sessions/$SESSION_ID/events/stream \
    -H 'anthropic-version: 2026-10-21' \
    -H 'anthropic-beta: managed-agents-2026-04-01' \
    -H "Authorization: Bearer $(gcloud auth application-default print-access-token)"
```

The script's setup notes should now list `ANTHROPIC_GOOGLE_CLOUD_PROJECT` and `ANTHROPIC_GOOGLE_CLOUD_WORKSPACE_ID` next to `SESSION_ID`, since the new URL reads all three. The version and beta headers were correct in the pull request and stay as they were.